A backend developer at a travel-booking company upgraded the Anthropic Python SDK and found unfamiliar entries for Claude calls in her service's trace viewer, though she had written no code to record them.

The cause is native OpenTelemetry tracing, which arrived in version 1.14.0 (2026-10-14). If an app registers a global tracer provider, the SDK creates spans with that provider after the upgrade, and those spans are exported with the rest of the app's traces. Requests also get trace context headers from the global propagator.

If she wants Claude calls to appear in her traces, her existing global provider is enough. If she wants them gone, she has two switches. She can pass `open_telemetry=False` to the client, or she can set an environment variable:

```bash
export ANTHROPIC_OPEN_TELEMETRY=false
```